The claude.ai organization plugin settings and the claude.ai user settings both accept a plugin marketplace hosted on GitHub Enterprise Server (GHES), and in both cases Anthropic's backend fetches the repository. In the organization plugin settings, the backend fetches and syncs it using the GitHub App created during admin setup, so nothing is needed per user once the marketplace is added. In user settings, the backend uses the submitting user's GitHub Enterprise connection, so that person needs their own GitHub Enterprise account connected to Claude. GHES support for Claude Code is available on Team and Enterprise plans.